An owner should hear the offer of a regular schedule for their business report a single time, and only after receiving a report they found useful. Claude is told not to raise the question a second time. The schedules available are a forward-looking Monday preset and a Friday recap. This one-offer rule is part of business-pulse, the skill in Anthropic's Small Business plugin that generates the report, known as the pulse.